**Do services in different languages treat Claude message threads alike?**

A team with a Python agent and a Go or Ruby chat service can expect the same thread handling in each, provided both use the SDK's message thread helper. Python, TypeScript, C#, Go, Java, PHP and Ruby share one behavior for this beta Messages API feature, although call names are spelled per language. Needs beyond plain turns, such as streamed replies, structured output or running tools, are also covered by the helper, along with `fork`, `params`, `append` and `update`. Only recent releases include it, for example Python `anthropic` 2.2.0 and Go v2.2.0.